**Nightly reboots that interrupt a greenhouse agent**

Every night, a commercial greenhouse restarts the machine running its watering-schedule agent. The developer's restart script ends the Python process abruptly, and she wonders what happens to a job still underway and to the agent's freshly edited notes.

For a self-hosted worker in Claude Managed Agents (beta), the fix is to cancel the worker's task instead of killing the process. Cancellation gives the Python SDK's `EnvironmentWorker` the chance to stop its in-flight work item and upload changed memory files before exiting. Three pieces make this work: `asyncio.create_task` wraps `worker.run()`, `loop.add_signal_handler` maps `signal.SIGINT` and `signal.SIGTERM` to `task.cancel`, and the final `await` suppresses `asyncio.CancelledError`.

```python
task = asyncio.create_task(worker.run())
loop = asyncio.get_running_loop()
for signum in (signal.SIGINT, signal.SIGTERM):
    loop.add_signal_handler(signum, task.cancel)
with contextlib.suppress(asyncio.CancelledError):
    await task
```

Here `worker` is the `EnvironmentWorker` instance, and `asyncio`, `contextlib` and `signal` are imported. Her restart script should send one of those two signals.